A university research assistant has a rough outline for a student housing study: a dozen questions, several multiple-choice lists, and a rule that commuters should skip the dormitory questions. She wants to work the design out step by step rather than all at once.

The Ninout connector for Claude supports interactive design of a form's structure, its questions, its choices, and its branching logic, meaning the rules that send respondents down different paths. She can draft the questions in chat, revise the choices, and then describe the commuter rule so Claude sets up the branch.

The same connector creates and publishes forms for a wide range of use cases, from surveys like hers to inquiry forms. It requires an Ask One, CREATIVE SURVEY, or Fan Fan Fan account and a contract for the Ninout MCP option.